Staff at a coworking company already open an internal transcript viewer every morning to see what members asked the Claude-powered room-booking assistant. A new developer has assembled sixty test messages and is deciding what format to invent for their approval.

No new format is needed. The Claude API skill's build-eval workflow (`/claude-api build-eval`) prefers whatever the app's owner already uses to look at prompts and transcripts, whether that is a viewer, a notebook they like or a markdown convention. The review exists so that someone actually reads the inputs, and matching their workflow is what gets that done.

The sixty messages go into the transcript viewer. A team without such a habit would get the default markdown file, or `report.html` from the report builder if the cases were already in the workflow's results row shape. An ad-hoc HTML page stays off the list.